**SDK client names for the Anthropic managed offering**

In the Anthropic SDKs, the client for Claude Models on Google Cloud (Anthropic managed) is `AnthropicGoogleCloud`, and five languages use a form of their own:

| SDK | Client |
| --- | --- |
| C# | `AnthropicGoogleCloudClient` |
| Go | `googlecloud.NewClient()` |
| Java | `GoogleCloudBackend` |
| PHP | `Anthropic\GoogleCloud\Client` |
| Ruby | `Anthropic::GoogleCloudClient` |

Each name contains `GoogleCloud`, written all in lowercase in Go.